**Two cloud recording scopes and the Zoom MCP tools behind them**

The scope `cloud_recording:read:content` was the one named when a missing-scope error came from the Zoom MCP tool `get_recording_resource` during testing. Listing was tied to a separate permission: `cloud_recording:read:list_user_recordings`, or an admin/master variant of it, appeared in the error from `recordings_list`. These observations are recorded in the Zoom plugin's MCP error reference in the anthropics/knowledge-work-plugins repository.